**Q: I've updated my tool definitions for programmatic calling. Can I keep using the regular, non-beta messages call I've always used?**

Not according to the Claude Cookbook tutorial of November 24, 2025. For Programmatic Tool Calling (PTC), where Claude writes code that calls your tools in the code execution environment, the tutorial requires the beta messages API. In the Anthropic Python SDK (the tutorial lists version 0.72 or later), that means `client.beta.messages.create` with `"advanced-tool-use-2025-11-20"` added to `betas`:

```python
response = client.beta.messages.create(
    model="claude-sonnet-4-6",
    max_tokens=4000,
    tools=ptc_tools,
    messages=messages,
    betas=["advanced-tool-use-2025-11-20"],
)
```

In this snippet, `ptc_tools` holds the tool definitions with `allowed_callers` set plus the code execution tool, and `messages` is the conversation so far.